**Q: Claude Science desktop app on Mac: does the sandbox hide its processes from EDR?**

A: No. On macOS, the Claude Science desktop app runs analysis code in a local sandbox, but the sandboxed analysis processes run as ordinary child processes. Host-level endpoint detection and response (EDR) tools can see them.

That answer is specific to macOS. On Linux, the app's sandboxed processes run inside a separate PID namespace with an isolated process view, so host-level EDR won't see them as ordinary children of the app. This describes the old standalone app, whose access ended on December 16, 2026 (January 8, 2027 for Enterprise). Claude Science is now in Claude.